**root-cause-capa: what the quality owner approves**

In the root-cause-capa skill of Anthropic's Claude for Manufacturing plugin, the quality owner approves the redaction diff, the side-by-side record of changes between an internal 8D report and its customer version, and not the redacted document itself. The skill's reason is that reading a clean customer version tells the reviewer nothing about what was taken out. It notes that the risk runs in both directions: something sensitive left in, or something the customer needed removed.